**Decision guide: locating content through the Claude Academy connector**

The Claude Academy connector gives Claude several ways to reach material on academy.claude.com, Anthropic's learning site. The right request depends on what you already know.

**You know the product but not the title.** Ask for a list, for example "List every Academy tutorial for Claude Cowork." The `list_content` tool returns everything published on Academy, optionally filtered. Filters exist for kind (course, lesson, tutorial, use case) and for product: Claude, Claude Cowork, Claude Code, the Claude Platform, and the other products Academy covers. Courses report their lesson count, and items with video report how many.

**You want individual lessons.** A plain list omits them. Ask for `kind=lesson`, or reach them through their course.

**You have a link.** Give Claude either the path, such as /courses/…, /tutorials/…, or /use-cases/…, or the full URL beginning with https://. A mistyped link yields `not_found`.

**Your link failed with `not_found` or `invalid_path`.** Check it for errors. Alternatively, ask Claude to search first and take the URL from one of the results.

**The page was just published and search misses it.** The index is refreshed with each site release, so the newest content can briefly trail the site. Supply the page URL and ask Claude to read it, or retry with a broader keyword.

**You were reading a translated page.** The connector's content is English-language, and Academy's translated pages aren't searched, so a search will not return them.